**Q: What numbers should I expect from the summary indexing step in the Claude Cookbook's RAG guide? I want a baseline before I run it.**

The Retrieval Augmented Generation (RAG) guide, published July 2, 2024, recorded these results for its Level 2 summary indexing pipeline over 100 questions:

- Average precision: 0.4533
- Average recall: 0.7142
- Average MRR (Mean Reciprocal Rank): 0.7733
- Average F1: 0.5546
- End-to-end accuracy: 0.79

The first four measure the retrieval pipeline, and end-to-end accuracy measures the final answers. That run used Claude 3 Haiku to generate answers and Claude 3.5 Sonnet to judge them. Treat the figures as a record of that model pairing, because absolute values are expected to differ when you re-run the evaluation on current models.